**Controlling MCP access centrally through an enterprise IdP**

An organization that wants to control access centrally through its enterprise identity provider (IdP) has an official Model Context Protocol (MCP) extension for that purpose: Enterprise-Managed Authorization, identified by `io.modelcontextprotocol/enterprise-managed-authorization`. Being opt-in, it needs a declaration of support from the client and from the server in their capabilities' `extensions` field. It is one of two MCP auth extensions, alongside OAuth Client Credentials, whose support is tracked apart from core MCP authorization.